**Q: I'm new to MCP and one of my tools runs a long batch job. Does the server have to hold the call open until the job finishes?**

Not under the Tasks extension of the Model Context Protocol (MCP), defined in SEP-2663, a proposal created on 2026-04-27 that is now Final. The extension lets a server answer a `tools/call` request with an asynchronous task handle in place of the final result. A task handle refers to work that is still running. The client keeps the handle and polls until the eventual result is available. The client has to declare support for the extension, and the server chooses whether to return a task. SEP-2663 records the design as accepted, so confirm the details against the current MCP specification and its changelog.